Adoption and Activity are figures that a skill's page in the Claude apps can show on Team and Enterprise plans. They report how much your organization has used that skill, a directory of instructions, scripts, and resources that Claude loads for a specific task. On the same two plans, a third figure labeled You can appear when you open the skill from your own skills list, and it covers your own runs.